**Managed settings and `autoMode`**

Managed settings are the way to deploy Claude Code's `autoMode` configuration across an organization. The `autoMode` block tells the auto mode classifier which repos, buckets and domains the organization trusts, so it stops blocking routine internal operations. Auto mode itself runs Claude Code without routine permission prompts, relying on that classifier to block what it judges irreversible, destructive, or aimed outside your environment.